**Q: I'm new to the Zoom Video SDK for Web. If the host changes the chat permissions in the middle of a session, how does my app find out so it can update the chat box?**

The SDK fires `chat-privilege-change` when the host changes the chat privilege. The new setting arrives in the payload as `chatPrivilege`, and it takes values such as `ChatPrivilege.All`, `ChatPrivilege.NoOne` and `ChatPrivilege.EveryonePublicly`. Register a listener on the client, read that field, and pass it to whatever code draws your chat interface. In the Zoom plugin for Claude, the event-handling guide does this with an app-defined `updateChatUI` function:

```javascript
client.on('chat-privilege-change', (payload) => {
  const { chatPrivilege } = payload;
  // ChatPrivilege.All, ChatPrivilege.NoOne, ChatPrivilege.EveryonePublicly
  updateChatUI(chatPrivilege);
});
```